A developer at a camping-gear shop has just taught her store's shopping assistant to handle a new kind of request, and she wants a handful of tests in place before anyone builds on it. The `/add-commerce-flow` command in the commerce-builder plugin for Claude Code, from the GitHub repository anthropics/commerce-agents, includes that work. In Step 4 it tells Claude to write a few starter eval cases for the added flow into the project's `evals/` directory, using ids from her own catalog. An eval case is a test of one agent behavior.

These cases are only a start. Their shape is defined in the plugin's commerce-evals skill, and a separate command, `/author-commerce-evals`, builds the full suite: a runner, the first ten cases against her catalog, and a replay gate for CI.

```bash
claude plugin marketplace add anthropics/commerce-agents
claude plugin install commerce-builder@claude-commerce-agents
```